# Troubleshooting: confusing `claude_code_credential_revoked` entries in the Compliance API

These entries apply to the `claude_code_credential_revoked` activity that the Claude Compliance API returns from `GET /v1/compliance/activities` when a Claude Code credential is revoked.

**The `credential_type` doesn't match the credential that was pasted.**
A revocation can be submitted as a pasted credential. In that case the kind is worked out on a best-effort basis and may be inaccurate. The mislabel affects neither the revocation nor the identifier: the activity records the pasted credential by its identifier in `jti`, and that value is the one to rely on.

**More kinds of credential were revoked than `credential_type` shows.**
The field is required and holds exactly one of five values: `agent_proxy_key`, `runner_pool_key`, `runner_token`, `session_token` or `unspecified`. That value describes the target of the revocation. Subject-targeted revocations cascade to all credentials delegated from the target, regardless of their kind, and the field does not enumerate the credentials that the cascade reached.

**A credential's identifier appears in the activity, yet that credential was not revoked.**
Check which field holds the identifier. If it is `delegating_jti`, the event was a chain revoke: each credential delegated from that one was revoked, and the credential itself was left alone. Only `jti` records a revocation of the credential together with its delegates.

**A search for an identifier finds nothing.**
`jti` is stored in the identifier's canonical form, so compare against that form. Search `delegating_jti` as well, since a chain revoke records its identifier there.